Claude Opus 5.5's results by `max_tokens` (the Claude API's per-response length cap) come from Anthropic's internal repository-task benchmark at default effort. A cap of 16,384 cut off 25% of attempts and solved 57.6% of tasks, and 64,000 solved 75.6%; both cost $5.38 USD per solved task at list prices. A cap of 128,000 solved 68.9% at $5.94 USD. Neither larger cap cut off any attempt, so the cap does not account for the gap between those two results, and each is a single run.